Years of flight-plan templates live as project files in the Claude Enterprise workspace of a drone mapping startup. A month after the startup added its own key, a developer drafts a note claiming that revoking the key would lock the search index for every file. A reviewer flags the sentence.

The reviewer is right. With a customer-managed encryption key (CMEK), content that was indexed before the key took effect stays under Anthropic's key until it's updated or deleted, and revoking the startup's key doesn't lock that older index.

Each old template has two ways out. Updating it after the key has taken effect gets it indexed under the startup's key, and the same holds for an existing chat. Deleting it also ends its time under Anthropic's key. The developer rewrites the note to separate files updated since the key took effect from untouched ones.